`ant beta:sessions:events stream` is the `ant` CLI command for watching a Claude Managed Agents session while it runs. It takes the session's ID in `--session-id`. Used with `--format jsonl` as below, the command writes every event to stdout at the time the event arrives, so you can follow the session in progress from the shell:

```bash
ant beta:sessions:events stream --session-id session_01JZCh78XvmxJjiXVy3oSi7K --format jsonl
```